Rania runs a small translation bureau and already uses the Abo Fles plugin with Claude. She would like its information to sit next to her conversation, where she can glance at it while she types.

Abo Fles Pane is the plugin that does this. It is listed in the Claude marketplace and adds a pane beside the chat for Abo Fles. One condition applies: Abo Fles Pane is a companion of the Abo Fles plugin and needs that plugin to work. Rania meets the condition because she has Abo Fles already. Her colleague Tomas, who does not have it, would need Abo Fles as well before the pane could work for him.

To get it, Rania opens the listing at https://claude.com/marketplace/plugins/abo-fles-pane and selects "Add to Claude", which opens in a new tab.